Multishot worked examples are several solved problems placed in a prompt. For current Claude models (Claude 4.6 and later, and Claude Haiku 4.5), they influence how the model tackles similar problems inside its thinking blocks, the content blocks that hold its reasoning. Each example should have three parts: the problem, the method to apply to it, and the expected answer.